**github-mcp-server v2.0.2 in Claude Desktop (third-party deployments)**

github-mcp-server v2.0.2 became the version behind the built-in GitHub connector in Claude Desktop v4.29.0 (2026-10-27), for third-party deployments. The update brought new tools that make changes, and these ask before every call by default. They are `update_issue_comment` plus three tools in toolsets that are off by default: `create_repository_ruleset`, `custom_properties_write` and `assign_copilot_to_issue_with_intent`.